**Self-hosted sandboxes in Claude Managed Agents (Python SDK)**

Self-hosted sandboxes for Claude Managed Agents gained support in version 0.103.0 of the Anthropic Python SDK, released on 2026-05-19, and that client release included sandbox helpers. Version 0.125.0, released on 2026-08-19, extended Managed Agents support with self-hosted sandbox memory and with web search config.